The membership software used by a climbing gym offers two ways to connect: an OAuth sign-in that yields a refresh token, or a fixed token that stays valid for a very long time. A developer wiring the gym's class-booking agent to that software's MCP server leans toward the fixed token because it is one value to paste.

In the Anthropic Terraform provider, which is in beta, the agent's secret goes in an `anthropic_beta_vault_credential`. Where a service supports OAuth, the preferred choice is an `mcp_oauth` credential with a refresh token, ahead of a long-lived static token. The membership software supports OAuth, so she picks `mcp_oauth`.

She also sets the credential's `mcp_server_url` to the same URL as the agent's `mcp_servers` entry, since the API pairs the two by URL alone. The credential's secret arguments are write-only, so Terraform keeps them out of state and plans.